**Q: Enterprise plan here. I tried to create an account with an app in the middle of connecting it to Claude and couldn't. Bug?**

It's a known limit rather than a bug. On Claude Enterprise plans, users can't sign up for an app while they connect it to Claude. The restriction is part of how signing in to other apps with Claude works, and that feature is in beta. The limit is stated for Enterprise plans specifically. For Team plans, the rule is that users can sign in with their Claude account on an app's site. So an Enterprise user who reaches the connection step shouldn't expect to create the app account during it.